**Design note: how Claude Code reuses Escape and the arrow keys**

Every keybinding in Claude Code belongs to a context, meaning a part of the interface, so one key can carry a different action in each. Left, Right and Escape show the pattern.

| Context | Left | Right | Escape |
| :- | :- | :- | :- |
| `Attachments` | `attachments:previous` | `attachments:next` | `attachments:exit` |
| `Footer` | `footer:previous` | `footer:next` | `footer:clearSelection` |
| `DiffDialog` | `diff:previousSource` | `diff:nextSource` | `diff:dismiss` |

`Tabs` follows the same horizontal scheme: Left or Shift+Tab runs `tabs:previous`, and Right or Tab runs `tabs:next`. The tab row needs focus for these to act, except in some dialogs such as `/help` and `/sandbox`, where they also work from a tab's content. In `Help`, Escape closes the help menu through `help:dismiss`.

Up and Down vary more. In `Attachments`, which covers image attachments in select dialogs, Down exits attachment navigation just as Escape does, while Backspace or Delete removes the selected attachment through `attachments:remove`. In `Footer`, Down or Ctrl+N runs `footer:down`, Up or Ctrl+P runs `footer:up` and deselects at the top, and Enter runs `footer:openSelected`.

`DiffDialog` applies to the earlier diff viewer, opened by `/diff` outside fullscreen rendering when `cc-plugin-diff` is disabled in `/plugin`. There the result depends on the view. `diff:previousFile` (Up, K) and `diff:nextFile` (Down, J) change files in the file list but scroll a single line in the detail view. Escape closes the viewer, unless you are in the detail view, where it takes you back to the file list.